The `id` field of a plugin marketplace object, as returned by the Claude API's List Plugin Marketplaces endpoint, is a string that identifies the marketplace and carries the prefix `marketplace_`:

```json
"id": "marketplace_01HxQ3v9KpZ2mTn8RwLc4Ys7"
```

Every object in the response's `data` array has one. The endpoint is `GET /v1/organizations/plugin_marketplaces`, part of the Plugins API, which is for Claude Enterprise organizations only. Claude Platform (Claude Console) organizations and organizations with HIPAA readiness enabled are excluded.